**Q: Our SSH log shows connections that open and drop with no login at all. Our developers use Claude Desktop against this host. Is it related?**

Possibly. Claude Desktop, which can run Claude Code on a remote machine in an SSH session, tests the machine's SSH port. For the test, Desktop opens a connection to the port and closes it without sending anything. In the SSH server's log, that shows up as a connection that closes before any login.

Such entries can be Desktop's port tests, though that isn't the only possible explanation. They differ from failed logins, which Desktop produces when it keeps trying to log in while a task still runs on a machine that refuses the user's key.